**Q: All I have from this vendor is their acceptable use policy. That should be enough for vendor-ai-review to work with, shouldn't it?**

An acceptable use policy alone is not enough. According to the vendor-ai-review skill in the ai-governance-legal plugin of anthropics/claude-for-legal, such a policy says what you can't do with the vendor's AI. The skill treats that as useful context, but the policy doesn't address whether the vendor can train on your data, what its liability is for AI errors, or whether it notifies you when the model changes. When only an acceptable use policy is shared, the skill tells Claude to ask for the service agreement or AI addendum. When no terms have been shared at all, Claude is told to ask for the actual contract language: the AI addendum, or the main agreement with AI provisions highlighted.